Estate agents drop property brochures into a listing tool, and Claude turns each one into a short advert. The developer has two ways to hand over a brochure: include the document in the request itself, or upload it first and keep it on Claude Platform.

The first is PDF support in the Messages API (`/v1/messages`). The second is the Files API (`/v1/files`), where a file is retained until it is explicitly deleted or reaches its configured expiration. A brochure that is read once suits the inline route, since it leaves no uploaded file to delete.

The two routes also differ in eligibility. The Files API is not eligible for zero data retention (ZDR) or HIPAA readiness. PDF support is eligible for both, but its HIPAA eligibility applies only to PDFs sent inline through the Messages API, not through the Files API.